**Learning who owns the next step on an account**

A customer-success teammate who needs the last activity on an account, its open items, and the owner of the next step can get all three in one Slack thread reply. Claude Tag produces that list for whichever account the message names, provided the channel has the required Go-to-market connection. For a renewal with a customer called Acme, the message to paste is:

```text
@Claude what's the state of the Acme renewal? Last activity, open items, and who owns the next step.
```